Copyright infringement notices about a Claude user can reach Anthropic through two channels. One is the form linked in the Anthropic Privacy Center article titled "I think a user is infringing my copyright. How do I report it?" The other is mail, sent to Anthropic PBC in San Francisco and marked "Attn: Legal / Copyright Agent". A copyright owner can choose either route to report the alleged infringement.